The organizer of a chess league wants a match report written each time a result is entered. Spotting a Webhooks page in the Console, he assumes that it will hand him an address where his scoring software can post results and set Claude Managed Agents to work.

That page does something else. Managed Agents webhooks travel one way only, from Anthropic to your server. They are notifications about session and vault state, such as `session.status_idled` or `vault_credential.refresh_failed`, and the URL entered under Manage -> Webhooks is your own HTTPS endpoint, which Anthropic calls. They do not trigger sessions.

Starting the report is a job for the league's application code: it receives the result from the scoring software and calls `sessions.create()`. A Managed Agents webhook becomes useful at the other end, where a subscription to `session.status_idled` tells the league's server that the session went idle.